Support engineers at Greta's software company must start each request to Claude with a ticket number, and a script rejects prompts that lack one. While testing, Greta sends a first message without a number, sees it rejected, and then finds a request for it at her inference provider anyway.

Her script is a `UserPromptSubmit` hook in Claude Desktop on 3P (third-party), a hook that can block a prompt. When it blocks, that turn stops and the user sees the hook's reason, so the rule worked.

The request she found has another origin. Claude Desktop sends each session's first message in a separate request to generate the session's title. That request has no tools and doesn't pass through hooks. Greta should therefore expect a blocked first message to still reach the provider, even though the turn itself was stopped.